Five routes fall under `ProcessEnvironmentWork`, the AWS IAM action that self-hosted sandbox workers use on Claude Platform on AWS:

```text
GET  /v1/environments/{id}/work/poll
POST /v1/environments/{id}/work/{work_id}
POST /v1/environments/{id}/work/{work_id}/ack
POST /v1/environments/{id}/work/{work_id}/heartbeat
POST /v1/environments/{id}/work/{work_id}/stop
```

In order, they poll for work items, post results, acknowledge, heartbeat and stop. The `Create*`, `Update*`, `Delete*` and `Archive*` wildcards do not match the action, so a policy meant to block these routes has to deny `aws-external-anthropic:ProcessEnvironmentWork` by name.